On Claude Platform on AWS, an alias ARN is refused when you create an external key config, and a key for your organization's own use must be single-Region. The value to supply is the full ARN of the AWS KMS key, with a ceiling of 2048 characters. In a `POST /v1/organizations/external_keys` request, that ARN is the `kms_arn` field of `provider_config`, whose `type` must be `"aws"`.

```json
{
  "provider_config": {
    "type": "aws",
    "kms_arn": "arn:aws:kms:us-east-1:111122223333:key/abcd1234-5678-90ab-cdef-000011112222"
  }
}
```